**OAuth sign-in on an MCP server does not replace handles**

OAuth sign-in tells an MCP (Model Context Protocol) server which person is using Claude. It doesn't tell the server which of that person's records a request is about. If Ana is signed in and planning two events, her request to add a room could apply to either one. The server still needs a handle, an ID returned when a record is created and passed back by Claude in later tool calls, whenever one person can have several records at once.